An operations lead at a publishing house wants to see only the individual people a colleague's Plugin was given to. Her current script downloads every share from the Claude Enterprise organization and throws away the group and company-wide ones afterwards.

The filtering can happen in the request. List Plugin Shares in the Plugins API takes an optional `target_type` query parameter that returns only shares with one kind of target. The values are `organization` for every member, `rbac_group` for one RBAC Group, and `organization_member` for one member.

For shares given to individuals, she sends:

```bash
curl "https://api.anthropic.com/v1/organizations/plugins/$PLUGIN_ID/shares?target_type=organization_member" \
    -H 'anthropic-version: 2026-10-21' \
    -H "Authorization: Bearer $ANTHROPIC_API_KEY"
```

Switching the value to `organization` tells her whether the owner shared the Plugin with everyone, and `rbac_group` shows the group grants.